**Separating prompt changes from application code**

A prompt kept in a codebase needs a PR, a CI run and a deployment to change, and the same again to revert. Teams that want to test and promote prompts apart from application code can hold them on the server as numbered versions, then ship a change with an update run or a new version value in config. Managed Agents works this way, and the workflow is four operations: create, update, pin and re-pin.